`ToolUseID` and `Result` are the two properties you set on `BetaManagedAgentsUserToolConfirmationEventParams` in the C# SDK for Claude Managed Agents (beta). `ToolUseID` takes the ID of the paused call, and `Result` takes `"allow"` or `"deny"`. Send this event whenever a call's evaluated permission is `"ask"`. That can apply to a `BetaManagedAgentsAgentToolUseEvent`, a `BetaManagedAgentsAgentCustomToolUseEvent` or a `BetaManagedAgentsAgentMcpToolUseEvent`; the MCP one also has `McpServerName`.

```csharp
var events = client.Beta.Sessions.Events;
Task Send(BetaManagedAgentsEventParams e) => events.Send(session.ID, new() { Events = [e] });
Task Confirm(string id, bool allowed) =>
    Send(new BetaManagedAgentsUserToolConfirmationEventParams { ToolUseID = id, Result = allowed ? "allow" : "deny" });
```